**Q: For an audit I need to show *where* each Claude Tag setting was configured, not just its value. Is there a field for that?**

Use `sources` (`Sources` in C# and Go). The Claude Tag API, in beta for Claude Enterprise organizations only, includes it on every channel and workspace object, naming the level each value comes from. For all settings except instructions, its contents depend on the kind of read:

| Read | Setting is set | Setting isn't set |
| --- | --- | --- |
| Stored values (default) | The channel or workspace itself | `null` |
| What applies (`include_inherited=true`) | The level that sets it | `{"type": "default"}` |

An audit that traces inherited values needs the second kind, because a stored read never points beyond the object you requested.